**Infrastructure change request: ingress for an Inference hooks endpoint**

*Purpose.* Let Anthropic reach our AI security server, the HTTPS service that returns allow or deny verdicts for Inference hooks in our Claude Enterprise organization.

*Firewall rule.* Permit port 443 from `160.79.104.0/21` and `153.61.216.0/21`. Both blocks are part of Anthropic's published outbound IP ranges. An earlier draft copied the inbound ranges listed on the same page, which don't cover all of these addresses, and that draft is withdrawn.

*Not in scope.* Signature verification stays in the application. The two blocks carry Anthropic egress traffic beyond Inference hooks, so a permitted source address doesn't show that a request is a hook delivery. The allowlist only shrinks exposure.

*Network path.* The verdict timeout runs across the connection, the TLS handshake, the request and the response, so proxy delay comes out of the scanner's time. For file frames, the separate file timeout includes transmission of the frame, and a large one can expire on a slow link.

*Restarts.* When a connection attempt fails, Anthropic makes one more attempt 100ms later, within the same timeout budget and with an identical `webhook-id` and signature. No other failure is retried, and once the server has responded the exchange is final. A deployment plan can't rely on retries to cover a longer outage.

*Capacity.* Under enforcement, every governed request in the organization takes longer by our round trip. Shadow mode still involves waiting in two cases: responses that produce a tool call frame when **Validate tool calls** is on, and each checked upload when file checks are on. Approval depends on a load test before the wide rollout.